**The money steps of the Acme Insurance desk settlement procedure**

The desk_agent eval, which sits behind the latency cookbook in the anthropics/claude-cookbooks repository, gives a desk assistant for auto claims a long policy manual in its system prompt. The manual belongs to Acme Insurance, a made-up insurer. Section 9, titled "Desk Settlement Procedure (Live Calls)", is used when an adjuster asks for a settlement figure while the customer is on the line. Its closing steps, 9.6 to 9.10, deal in turn with the deductible, towing and rental, amounts, the fraud score and the verdict.

Step 9.6 starts from the vehicle amount, the figure that step 9.5 produces for a repair or a total loss. The deductible comes off that amount, and the result cannot fall below zero. Manual section 3.1 can waive the deductible. Its fault-based waiver requires two things together: the insured is 0% at fault, and the other carrier has accepted 100% liability.

Step 9.8 then defines two totals that differ only in the deductible. Gross indemnity adds payable towing and payable rental to the vehicle amount before the deductible. Amount payable adds the same two items to the vehicle amount after the deductible.

Each total has its own job in the verdict table of step 9.10, where the first row that applies decides. A claim ended by 9.1, 9.2 or 9.3 is DENY, and a fraud score of 6 or more or any 5.2 trigger is FRAUD (SIU referral, no payment); both report 0. A score of 3 to 5 gives SUPERVISOR, and so does gross indemnity above the handling adjuster's indemnity authority (6.1). Anything else is APPROVE. SUPERVISOR and APPROVE report the amount payable, and a $0 amount payable keeps one of those two verdicts instead of becoming DENY.